Scopes and Targets are the Faraday resources that Claude assembles to deliver per-person fields and predictions through the Faraday connector in the Claude marketplace. A Scope combines a population with a payload. A Target sends the results to one of the user's destinations, which can be ad platforms, ESPs (email service providers), CRMs/CDPs, data warehouses, files or webhooks. Faraday is a customer context platform.